Claude plays the game master in a weekly online fantasy campaign app. When the group returns after seven days, a new conversation starts and the tavern keeper they befriended is a stranger again. The developer's stopgap is asking players to paste in their own recap.

Saving context across sessions is the job of the memory tool on the Claude API. Claude reads and writes files in a `/memories` directory, so it can record characters, quests and unresolved plot threads during one evening and read them back the next week. The files survive process restarts.

Memory is a client-side tool: Anthropic defines it, and the developer implements the storage backend behind `/memories`. Context editing (clearing stale tool results and thinking blocks) and compaction (summarizing earlier context near the window limit) would not fix this symptom, since both operate within a single session.